**Code review question. A teammate wrote `serviceAccounts.workspaces.remove(serviceAccountID, ...)` to pull a service account out of a workspace with the Anthropic TypeScript SDK. It matches their `add` call, but is it correct?**

It's the wrong ID. The beta method's signature is `client.beta.organization.serviceAccounts.workspaces.remove(workspaceID, { ...params })`, so the workspace ID goes first. The service account ID is the first argument only for `list` and `add` on that resource, which makes copying the pattern from `add` an easy mistake.

```ts
const result = await client.beta.organization.serviceAccounts.workspaces.remove(
  workspaceID,
  { ...params },
);
```

That call sends DELETE /v1/organizations/service_accounts/{service_account_id}/workspaces/{workspace_id} and returns a `WorkspaceRemoveResponse`. The workspace ID is the last segment of the URL.